**Q: Which example configs does the Claude Code settings README compare?**

A: Three of them: `settings-lax.json`, `settings-strict.json` and `settings-bash-sandbox.json`. The comparison table is in the README of the `examples/settings` folder in the anthropics/claude-code GitHub repository. Each file has a column, and each row is a restriction, such as blocking plugin marketplaces, denying the web fetch and search tools, or requiring the Bash tool to run inside a sandbox. A check mark shows which file applies which restriction. The README warns that these examples are community-maintained snippets that may be unsupported or incorrect, and that you are responsible for the correctness of your own configuration.